Removing `:<chart-version>` from the chart address is the stopgap for a Claude Enterprise MCP tunnel install that Helm stops with `chart reference digest mismatch`. It applies after you've confirmed that your chart version and digest are both correct, and it's meant for an urgent change while your Anthropic account team looks at the mismatch. Leave the digest in the address, and make sure it's the one you verified, not the registry's digest from the error, which can belong to a replaced chart.